**Q: Doesn't the Rust client in the MCP "Build an MCP client" tutorial require a `.env` file? Mine lists the server's tools and then exits, and I don't have one.**

The `.env` file is optional. When it's missing, this Model Context Protocol (MCP) client reads `ANTHROPIC_API_KEY` from the environment instead. What you're seeing is the behavior for a key that is unset or empty: the client connects, prints the server's tools, and exits with instructions for setting the key.

There are two fixes. You can export the key in your shell:

```bash
export ANTHROPIC_API_KEY=your-api-key-here
```

Or you can create a `.env` in the directory where the client runs, containing:

```text
ANTHROPIC_API_KEY=your-api-key-goes-here
```

An empty value counts as unset, so make sure the variable actually holds your key.